A company has just opened operations in a new jurisdiction, and its legal operations manager wants to record that in the contracts tooling. She wonders whether the edit stays local or reaches the other legal tools her team uses.

It reaches all of them. Under the `/commercial-legal:customize` skill, from the commercial-legal plugin in Anthropic's claude-for-legal repository, company name, industry, jurisdictions, practice setting and stage count as shared-profile changes. Claude is told to write them to the shared company profile:

```
~/.claude/plugins/config/claude-for-legal/company-profile.md
```

Because that file is shared across all 12 plugins, the skill has Claude add a note: "This change affects all 12 plugins — any plugin that reads your jurisdiction footprint now sees [new value]." Her new jurisdiction is therefore entered once and becomes visible to every plugin that reads it.